**`OTEL_EXPORTER_OTLP_ENDPOINT` in the Claude Code HIPAA settings example**

`OTEL_EXPORTER_OTLP_ENDPOINT` should point at the organization's own collector when the HIPAA settings example from the anthropics/claude-code repository is deployed. The collector's host also goes into `NO_PROXY` and `no_proxy`, beside `localhost` and `127.0.0.1`. Exports then go straight to the collector, since a corporate proxy often can't reach an internal host. The loopback entries keep local HTTP MCP servers and other loopback endpoints off the proxy. Where the proxy is the only route to the collector, only the two loopback entries stay.